Task budgets come with a recommended usage pattern: choose a generous budget, then let Claude self-regulate against the countdown that the server maintains. Trying to mirror that countdown in client code is discouraged. In this Claude API beta (header `task-budgets-2026-03-13`), the countdown follows the tokens a model such as claude-opus-5-6 has processed in the current agentic loop, and a client that resends full history may count differently. The allowance is set through `total` in `output_config.task_budget`.